Hassan spent weeks getting per-member grants right in his university's Claude Enterprise organization. Now the admissions office wants Claude in its Slack channel, and he expects those grants to follow each person in.

They won't cover it. Claude Tag, which brings Claude into Slack and is in beta on the Team and Enterprise plans, is channel-scoped: in a channel Claude works under its own identity with the access attached to that channel. It inherits little from the per-member setup, and because channel-scoped access is new, earlier per-member grants can't cover it. Claude Tag is configured fresh for the channels that get it, with a Primary Owner or Owner granting channel access and connecting the chosen tools, data and codebases.

Two parts of Hassan's earlier work do hold: model access and the role capability still apply.